**Permission mode keys in Claude Desktop on 3P**

Five Capabilities keys manage permission modes in Claude Desktop on 3P (third-party):

- `autoModeEnabled`: Allow Auto mode
- `autoModeClassifierModel`: Auto mode classifier model
- `autoModeRules`: Auto mode rules
- `disableBypassPermissionsMode`: Disable bypass permissions mode
- `skipApprovalsEnabled`: Allow "Skip all approvals" mode

Each key has the Admin Console badge, which indicates that it also works with Admin Console deployments.